A help center editor at an accounting software company receives drafts from many agents, and she needs to see at a glance where each one came from, who should check it, and how to file it.

Drafts produced by the `/kb-article` skill in Anthropic's customer-support plugin arrive in a fixed layout that covers this. Under the heading "KB Article Draft" come five fields: Title, Type, Category, Tags, and Audience. Type is How-to, Troubleshooting, FAQ, Known Issue, or Reference. The full article follows. At the end, a "Publishing Notes" block lists the Source (ticket number, customer conversation, or internal discussion), existing articles to update if the content overlaps, and "Review needed from," which names a subject matter expert (SME) or team if technical accuracy needs verification. The last note is a suggested review date, meaning when to revisit the article for accuracy.